One list call gives a reviewer the queue of Claude Enterprise members waiting for a higher spend limit, along with who is asking, what cap they have now and how much they have spent this period.

```python
client = anthropic.Anthropic()

pending = client.beta.organization.spend_limits.increase_requests.list(
    status=["pending"], limit=100
)
```

Filtering on `status=["pending"]` in this Python SDK call to the Spend Limits API keeps the requests still awaiting a decision. No extra lookup is needed to decide, because the requester's ID arrives in `actor.user_id`, and the effective `amount` and `period_to_date_spend` arrive in the live `spend_summary`.